**Q: I'm logging Zoom RTMS signaling traffic and keep seeing `msg_type` 6, 8 and 9. What are they, and how do I tell when someone joins or turns on a camera?**

On the signaling WebSocket, which is the RTMS control plane, `msg_type` 6 is EVENT_UPDATE, 8 is STREAM_STATE_UPDATE and 9 is SESSION_STATE_UPDATE. Joins and camera changes arrive inside EVENT_UPDATE, which has its own event type. The Zoom plugin's manual RTMS example (anthropics/knowledge-work-plugins) reads that type as follows:

```javascript
const eventType = msg.event?.event_type ?? msg.event_type;
```

It handles event types 2 ACTIVE_SPEAKER_CHANGE, 3 PARTICIPANT_JOIN, 4 PARTICIPANT_LEAVE, 5 SHARING_START, 6 SHARING_STOP, 8 PARTICIPANT_VIDEO_ON and 9 PARTICIPANT_VIDEO_OFF. A join is therefore event type 3 and video turning on is event type 8. Event types and message types are separate numberings, so 6, 8 and 9 mean different things in each.